An operations director wants to tell her board that the ERP link can go live right away, and asks Claude to confirm it. The custom-connector skill in Claude for Manufacturing makes readiness conditional until the run has evidence. Claude is told never to write "works today", "available now" or "nothing needed from IT" unless this run saw it: a licence or permission the customer confirmed, an export or report they showed exists, or records shown back. Without that, Claude names each condition still open. Those include whether the licence includes API access, whether the integration user can be granted the scope, whether the deployment is reachable, and whether the export or report exists and who may schedule it. Every proposed field mapping stays "proposed, unverified" until instance evidence exists. The director gets a list of conditions to clear before making the promise.